**Q: I'm new to procurement legal work and someone handed me a vendor's AI addendum. If I run it through the vendor-ai-review skill, what comes back?**

The output has four parts. The vendor-ai-review skill, in the ai-governance-legal plugin of Anthropic's anthropics/claude-for-legal repository, produces a bottom line, a term-by-term review of the vendor's AI terms, recommended redlines (proposed edits to the contract language), and routing for the case where the vendor won't move. The skill labels that last part "if-they-won't-move routing". Treat all four parts as a draft: the plugin's README says every output is for attorney review and is not a legal conclusion, and that a lawyer reviews, verifies and decides.